An architect at a publishing firm, Lena, has three teams that each check agent requests differently. One does it inside the application, another in a helper running beside it, and the third calls a separate service, and nothing carries over between them. The MCP Interceptors Working Group addresses this split. It is defining interceptors as a new MCP primitive, validators and mutators that are to be discoverable and invocable through MCP's existing JSON-RPC patterns. Its charter, dated 2026-04-21, names three deployment models: in-process, sidecar and remote service. Demonstrated interoperability across those three is one of the group's success criteria. Lena's teams map onto the three models, but the charter presents this interoperability as something to be shown, and it listed SEP-1763: Interceptors as a Draft.